**An exact version that still gets refused**

Rafael maintains a listed plugin for a design agency with Verified status. His update adds a hook that runs a formatter at a fixed version number, and he can't see why the Claude plugin directory's scan, which runs on new commits after submission, refuses it.

An exact version isn't enough in a hook, in a skill's `` !`…` `` line, or in a script, including a script that starts a server. Those places need a lockfile too, a committed file that pins the packages: `package-lock.json` for npm or `uv.lock` for Python.

For an organization with Verified status, the scan refuses a new plugin that has this kind of problem, and an update that adds one. The finding is **Installs code in a way the directory can’t check**, and it names the problem. What Rafael's live version already has can stay as it is, so he adds a lockfile for the new hook's package.